**Reference sheet: the Windows-MCP toolset**

Windows-MCP, an MCP server that connects AI agents to the Windows operating system, comes with 18 tools. Its Claude marketplace listing names them in this order:

1. App
2. PowerShell
3. FileSystem
4. Screenshot
5. Snapshot
6. Click
7. Type
8. Scroll
9. Move
10. Shortcut
11. Wait
12. Scrape
13. MultiSelect
14. MultiEdit
15. Clipboard
16. Process
17. Notification
18. Registry

**What the toolset covers.** The listing describes a "Rich Toolset for UI Automation", where UI means user interface. It includes tools for three things: controlling the keyboard and mouse, managing windows, and capturing the state of a window or of the UI.

**How the server works with Windows.** Interaction with Windows UI elements is native, according to the listing. Opening applications, controlling windows and simulating user input are among the abilities that it attributes to Windows-MCP under the heading "Seamless Windows Integration".

**Whether the set is fixed.** One of the key features is titled "Customizable & Extendable". The claim there is that developers can easily adapt the tools or extend them when a custom automation workflow or an AI integration calls for it.